**Q: The rule I got from the MCP tunnels create-tunnel modal says `workspace:manage_tunnels`, while my other federation rules say `workspace:developer`. Did I misconfigure something?**

That's expected. In Workload Identity Federation, a federation rule sets the OAuth `scope` granted on the Anthropic access token it mints. The default is `workspace:developer`, which grants the same access as a workspace API key, and that is what your other rules show.

Some products lock the scope when you create a rule from their flow. MCP tunnels is one example: its create-tunnel modal creates rules scoped to `workspace:manage_tunnels`. The differing value came from the place where the rule was created, not from a setting you got wrong.